The **Identity provider links** tab connects a Keycloak user to its agent in a self-hosted Claude Managed Agents deployment. The administrator links the deployment's provider, entering the agent ID as **Username** and the workload authorization grant's `sub` as **User ID**. The `sub` starts with the deployment's issuer URL, with `wimse` in place of `https`, followed by `/issuers/default/agent/` and the agent ID. If the operator supplies a tenant ID for the agent, it replaces `default`.